**Q: Shortest working pattern for the commerce-agents shopping agent on Bedrock with the Agent SDK?**

The deployment guide in Anthropic's commerce-agents repository gives this one:

```python
from claude_agent_sdk import ClaudeSDKClient
from shopping_agent_sdk import make_options

options, toolset = make_options()
options.env.update({"CLAUDE_CODE_USE_BEDROCK": "1", "AWS_REGION": "us-east-1"})
options.model = "us.anthropic.claude-sonnet-5-5"
async with ClaudeSDKClient(options=options) as client:
    ...
```

It has four steps. `make_options()` supplies the options and the toolset. The `env` update tells the Claude Code CLI, which the SDK launches, to use AWS Bedrock in `us-east-1`. Next, `options.model` is set to `us.anthropic.claude-sonnet-5-5`. Last, `ClaudeSDKClient` opens with those options, after the variables are in place.